**We've got parts sitting in the item master that nobody planned or ran this month. Will those clutter the exceptions list every morning?**

They won't. The `daily-production-report` skill in Anthropic's Claude for Manufacturing plugin treats such a part as a genuine one-sided record, like a machine with no downtime or a supplier with no purchase orders in the window. That is Class 6 in the mismatch classes of the `data-consolidate` skill: *report, do not alarm*. These records are never counted as exceptions. They go in a separate "Checked, nothing wrong" block, one line each, such as *"in the item master, not planned and not produced this month."* The skill's reason is that one false alarm makes a supervisor stop reading the rest of the list. A one-sided record carrying `contradicted_by` is different: it is an exception.